At a weekend hackathon, four teammates building a dog-walking route app have each saved a first Claude program in a favorite language, and now they are asking one another how to launch them. The Claude API quickstart gives one command per Anthropic SDK, run from the project directory:

```bash
python quickstart.py     # Python
npx tsx quickstart.ts    # TypeScript
dotnet run               # C#
go run .                 # Go
```

The Python and TypeScript commands name the file directly. The other two don't, so the file location matters: the C# code lives in `Program.cs` and the Go code in `main.go`. The TypeScript file runs through `tsx`, invoked with `npx`. Before running anything, each teammate installs the SDK and either signs in with `ant auth login` or sets `ANTHROPIC_API_KEY`. Each program then prints the text of Claude's answer in the terminal.